**Q: I'm new to Claude Code and keep seeing both "Remote Control" and "cloud session". How do I decide which one to use?**

Ask whether the work is already happening on your computer. Choose Remote Control, which connects claude.ai/code or the Claude mobile app to a Claude Code session running on your machine, when you're in the middle of local work and want to keep going from another device. Your computer must stay on for that.

Choose a cloud session, which runs on cloud infrastructure, when you want to:

- start a task without any local setup,
- work on a repo you don't have cloned, or
- run multiple tasks in parallel.

Continuing a desk refactor from your phone suits Remote Control, while starting work on an uncloned repo suits a cloud session.